At a community radio station, editors keep changing a bulletin while Claude is still writing it, and the edits get overwritten. The developer locks the draft when the first word shows up and guesses when to unlock it.

A stream from the Claude Messages API marks its own boundaries. It opens with exactly one `message_start` event, which carries the message metadata. It closes with exactly one `message_stop` event, which says that the message is complete. The `message_delta` event holds message-level updates, so `stop_reason` and usage are reported there. In the TypeScript SDK:

```typescript
const stream = client.messages.stream({
  model: "claude-opus-5-6",
  max_tokens: 64000,
  messages: [{ role: "user", content: "Draft the noon bulletin" }],
});

for await (const event of stream) {
  if (event.type === "message_start") lockDraft();
  if (event.type === "message_stop") unlockDraft();
}
```

`lockDraft` and `unlockDraft` are the station's own functions. An interrupted stream may leave incomplete content, so the editor also needs a way to release the lock after a failure.